Researchers interested in how well an AI model analyzes data can look to a standard test built on real biology work. It has the model carry out more than 50 analyses, with nearly 300 questions to answer about what those analyses produced. Claude Academy's AI Fluency for Scientists (beta) lists this data analysis benchmark under the name BixBench.